**Where does root-cause-capa sit among the other Claude for Manufacturing skills? What feeds it and what does it kick off?**

It is step 2 in two of the plugin's chains of skills. In Chain 2, inspection to CAPA (corrective and preventive action), it follows `ncr-writeup`, which hands over the nonconformance report. That chain closes on the 8D corrective action report and its redacted customer pack. In Chain 5, supplier escape to alternate source, root-cause-capa emits the supplier-caused flag, and that flag triggers the `supplier-quote-request` skill.